**Q: My understanding is that when a raised goal stalls in /math-proof:siege and the judge goes back to the result it already proved, it basically stops sending new attempts. Right?**

That's right. In the siege skill of Anthropic's math-proof plugin, the judge may raise a proved goal to a more significant statement, and returns to the proved one if two waves of queries bring the raised goal no nearer. The plan step that comes back composes no new queries at all, apart from any verify queries (line-by-line checks of the written proof) that the audit rule still requires for the goal being returned to. If some are still owed, there is one audit wave, and then the judge concludes.